**Q: I manage our company's Claude account. Can I control the add-ons people install in Claude Desktop, or is that up to each person?**

On Claude Team and Enterprise plans, you can control them. The add-ons are called desktop extensions. They run on your members' own computers, where they can use files and tools, and members choose which ones to install unless you limit them. It's worth deciding which extensions you want to allow.

You have three broad options: give members the extensions your organization builds, limit members to a list of approved extensions, or turn extensions off. Each control has limits, so check what happens to extensions that members already have installed before you rely on a list.